**Beta headers for agents and for the Skills API**

Agent creation and the Skills API sit on different sides of the beta line on Claude Platform. Creating a Claude Managed Agents agent uses the beta header `managed-agents-2026-04-01`. The Skills API is a separate API for managing custom skill definitions, the reusable expertise packages that an organization authors for its agents. It is out of beta, and its requests need no beta header.